**Why the Claude Code Security Reviewer Action accepts custom scan instructions**

Custom security scan instructions are a feature of the Claude Code Security Reviewer GitHub Action that adds extra vulnerability categories to its audit. The action's documentation explains the feature by saying that organizations often have specific security concerns, and it names four origins for them: the technology stack (GraphQL, gRPC, specific cloud providers), compliance requirements (GDPR, HIPAA, PCI DSS), industry-specific vulnerabilities (financial services, healthcare), and custom frameworks and libraries.